**`claude agents --agent`**

`--agent` on `claude agents` sets the subagent that Claude Code's agent view (research preview) uses when a dispatch prompt doesn't name one. A prompt names a subagent either with `@name` or as its first word. Without the flag, the default is the `agent` setting if one is set, and otherwise the built-in catch-all `claude` agent. Naming a subagent in the dispatch input overrides both the flag and that default.

```bash
claude agents --agent <name>
```